**Q: What's the worst case with a Claude API message thread? I figure it throws an exception, or at most we're back to our old speed.**

It can be worse on both counts. Normally a thread lets each call after the first, called a continue, send only its new messages. When a continue can't go on, the whole conversation is sent again, and that path is slower than having used no thread at all.

You also may not get an exception. An SDK helper may resend the conversation, or drop the thread, without any error reaching your application code. Error handling won't necessarily see the problem, so watch request bytes: large requests showing up after a conversation's first call are the sign of it.